"Which room?" has one answer. "What equipment do you need?" may have several. Priya is building a meeting-room booking server on the Model Context Protocol (MCP) and needs to ask both questions with a fixed list of options.

MCP proposal SEP-1330, created on 2025-08-11, introduced a distinction that matches her case. A single-select enum is for questions where only one value can be selected, so it suits the room. A multi-select enum is for questions where more than one value can be selected, so it suits the projector, whiteboard and speakerphone. The proposal noted that asking a user to pick multiple entries is a common pattern. In a user interface, single-select corresponds to radio buttons and multi-select to checkboxes.

SEP-1330 is Final and reflects no later protocol changes, so Priya should verify details in the current MCP specification.